Tunde works as a freelance assistant for a wedding photographer. His week consists of preparing posts, replying to couples, tracking session dates and following up on package sales. He would like help in Claude with all four jobs and wants to know what he can count on.

In the AI Social Hub by MakeBox plugin, listed in the Claude marketplace, the component aimed at this work is `social-workflow`. It helps a user manage social content, customer conversations, bookings and sales.

Two conditions apply. Tunde must be an authorized AI Social Hub & CRM user, CRM being the customer relationship management system that holds the photographer's client records. The help also applies only where the connector exposes those tools. The connector is the plugin's other component, AI Social Hub, which connects to `social.makebox.ai`. If it exposes no tool for bookings, for example, bookings fall outside what `social-workflow` is described as covering.